A support answer is easier to check against its article when the reply says which article it used. Retrieval grounding can be combined with a fixed response format to ask Claude for that. Anthropic's IT support example shows the result for a user who forgot an email password, abridged here:

```text
<response>
  <kb_entry>1: Reset Active Directory password</kb_entry>
  <answer>...</answer>
</response>
```

The answer followed the four steps of entry 1, starting at password.ourcompany.com. The field that carries the ID and title is `<kb_entry>`, whose placeholder in the prompt reads "Knowledge base entry used".